Blind spots in enterprise security often come from budget: teams typically load only an affordable fraction of their data into a SIEM, short for security information and event management platform, because full ingestion is frequently too complicated and too expensive at enterprise scale. Whatever falls outside that fraction goes unseen. This account comes from the Claude case study on Vega. In it, Vega Co-founder and CTO Eli Rozen said that the data AI agents can access limits how effective they are, and he called most security architectures too fragmented or too slow for agentic cyber defense at scale.